**The risk detection page on our self-hosted Managed Agents server flipped to "Failed" this morning. How do I tell a one-off from a real problem?**

Try again first: click **Run check**, or wait for the next check. The same advice covers "Last check didn't finish". A check fails if the server shuts down while it's running, so a recent shutdown may explain it.

If the failure repeats, work through these steps:

- Search the server log for `call failed`. The `status` there is your inference provider's answer.
- Verify that the server's inference credential can call `claude-haiku-5-5`.
- Confirm that you've met the provider's requirements.